**User scope (Claude Code MCP servers)**

User scope makes a Model Context Protocol (MCP) server available across all your projects on your machine. Claude Code stores the server in `~/.claude.json`, private to your user account, and it is not shared with your team. Select it with `--scope user` when you add the server, as in this example with an HTTP server named `hubspot`:

```bash
claude mcp add --transport http hubspot --scope user https://mcp.hubspot.com/anthropic
```